Four removed names collapse into three when transport and proxy references are ported from 0.x to 1.x of the `anthropic` Python SDK. Both proxy names, `anthropic.ProxiesTypes` and `anthropic._types.ProxiesDict`, end up as `httpx2.Proxy`. The transports map one to one: what was `anthropic.Transport` is written `httpx2.BaseTransport`, and the async `anthropic._types.AsyncTransport` is written `httpx2.AsyncBaseTransport`. All three replacements are imported from `httpx2`, not from `anthropic`.